A public aquarium's staff assistant answers questions about tank conditions. The monitoring vendor's remote server has a tool that draws a week of pH readings as a chart, and another that captures the control panel's screen. The developer has been avoiding both, assuming that only text can come back from a tool.

That assumption is too narrow. The MCP connector, the beta feature that links the Messages API to remote Model Context Protocol (MCP) servers with no client to build, can get images from MCP tools. Charts and screenshots are typical examples.

To make the tools available, the developer lists the vendor's server in `mcp_servers` with an `https://` URL and references it from an `mcp_toolset` entry in `tools`, leaving the chart and screenshot tools enabled. The request needs a supported model, such as `claude-sonnet-5-6`, and the server must be publicly exposed through HTTP.